**Q: If I pick Auto-fill on a TRES gap and leave the defaults alone, what is the rule called and when does it end?**

The `tres-recon-gaps` skill in the TRES Finance plugin for Claude Code pre-fills the name in the form `Auto gap-fill · <asset> · <wallet>`, and you can edit it. Unless another value is given, `endDate` defaults to 2 years from today. The rule is an auto gap-fill rule, created with the `createReconciliationGapFillRule` mutation to resolve a reconciliation gap. Its `assetId` comes from `asset.key` on the gap row, and both `startDate` and `endDate` are passed as ISO date strings such as `"2026-04-07"`.